**Q: Is there some way to check a plugin marketplace from a script? One of ours is a repo and another is packed up as an archive. I'm writing in TypeScript against Anthropic's SDK.**

Yes, and there is a method for each case. The Anthropic TypeScript SDK has two validation methods on `client.organization.pluginMarketplaces`:

```ts
// POST /v1/organizations/plugin_marketplaces/validate_archive
await client.organization.pluginMarketplaces.validateArchive({ ...params });

// POST /v1/organizations/plugin_marketplaces/validate_repository
await client.organization.pluginMarketplaces.validateRepository({ ...params });
```

Use `validateRepository` for the repo and `validateArchive` for the archive. Both return the same type, a `PluginMarketplaceValidationReport`, so one piece of code can handle either result. Neither method takes a marketplace ID as a positional argument, and neither path contains one. The only argument is the params object.